# Troubleshooting: Missing or Disconnected Spans from the Anthropic TypeScript SDK

These checks apply to OpenTelemetry tracing of Claude API calls made with `@anthropic-ai/sdk` in TypeScript. A span is one timed operation in a trace.

**Early calls have no spans.** Check the order of startup. The tracer provider, the object that creates spans, has to be registered ahead of the first call that should be traced. Move this line, with `provider` as your tracer provider, above that call:

```typescript
import { trace } from "@opentelemetry/api";
trace.setGlobalTracerProvider(provider);
```

**One client is silent while others are traced.** Look at how it was constructed. A client built as `new Anthropic({ openTelemetry: false })` has OpenTelemetry turned off. Remove the option if tracing was intended.

**SDK spans don't sit under my spans.** Two things matter here. First, a context manager is what allows SDK spans to nest under yours, so register one:

```typescript
import { context } from "@opentelemetry/api";
import { AsyncLocalStorageContextManager } from "@opentelemetry/context-async-hooks";
context.setGlobalContextManager(new AsyncLocalStorageContextManager());
```

Second, make the SDK call from within one of your own spans. The intended shape has three levels: your span holds the SDK span, and the SDK span holds the Claude API span.

**Requests lack `traceparent` and `baggage` headers.** Creating a `TracerProvider` from `@opentelemetry/sdk-trace` installs no propagator, the component that writes trace context into headers. The Anthropic SDK sends those two headers through whichever propagator is registered globally. Call `propagation.setGlobalPropagator(...)` yourself, importing `propagation` from `@opentelemetry/api`.